The earnings-analysis skill in Anthropic's financial-services repository puts a date check on every earnings call transcript. Before using any transcript, Claude is to verify the date shown on the transcript itself, and that date must match the earnings release date within ±1 day. The skill's example of a failure is a transcript that says "Q2 2023" when the release was "Q3 2024", which means the wrong transcript was obtained. It names grabbing an old transcript without checking the date as a common mistake.